**Q: Two things went sideways in my study. One parameter I asked to vary turned out not to drive the model, and I never signed off on the number of variants. Will the report mention either one?**

Both are flagged. Under the claude-for-manufacturing variant manifest contract, `requested_not_driving` lists parameters the engineer wanted to vary that are not driving dimensions in the model:

```yaml
parametric_check:
  ran: true
  driving_parameters: ["wall_thickness", "rib_count", "fillet_radius"]
  requested_not_driving: ["hole_pattern"]
```

When that list is non-empty, the `trade-study-report` skill states that part of the requested design space was not explored. The header field `variant_count_confirmed` records whether the engineer approved the count before generation. When it is false, the skill notes that the variant set was not confirmed with the engineer.